**Publishing and rebuilding sites on Opus Growth AI Server from Claude**

Deploying a zip, rebuilding a Next.js or Vite site, and working with redirects, blocked paths and headers are website tasks that the OG Ads Manager plugin for Claude lists. They apply to sites hosted on Opus Growth AI Server, where users build, edit and publish on their own hosting server. Within the plugin, the component responsible for this work is named `ai-server`.